A furniture maker charts which arguments Claude passes to tools during cloud sessions. The developer wrapped the JSON decoding in a catch-all that swallows errors, and the longest tool calls are now silently missing from the chart.

Those failures are predictable. The Compliance API's remote session messages endpoint, a Claude Enterprise feature, shortens the input of a `tool_use` block (a tool call) at `tool_use_input_max_bytes`, which is 10,000 bytes by default. An input cut this way is no longer valid JSON, and its block carries `"truncated": true`.

The flag replaces the catch-all. Parse `input` only from blocks that are not truncated. For the others, raise the cap and fetch the transcript again, for example with `tool_use_input_max_bytes=-1`, which requests the server maximum of about 1 MiB for each string. A block that is still truncated after the refetch should be counted as skipped, not parsed.